A technical writer is updating a tutorial for the Claude Cookbooks and asks which model names will pass review without comment. The repository's `model-check` command, in `.claude/commands/model-check.md`, requires every model reference to come from the current public models list, and it names that list as currently holding four IDs:

- `claude-opus-5-5`
- `claude-sonnet-5-5`
- `claude-fable-5-1`
- `claude-haiku-4-5`

These four come with a condition. The command has Claude fetch the models overview page at https://platform.claude.com/docs/en/about-claude/models/overview.md, and the written list ends with the words "trust the fetched page if it differs". Should the page show a different set on the day of review, Claude follows the page. The writer can start from the four IDs and confirm them against the overview page.